An engineering lead notices that every time the in-app Zoom meetings on iOS break, each teammate starts looking somewhere different. She wants one agreed sequence for the first few minutes of triage.

The Zoom plugin for Claude includes a Meeting SDK iOS 5-Minute Preflight Runbook with eight numbered checks, to be run before deep debugging. They come in this order:

1. Integration surface
2. Required credentials
3. Lifecycle order
4. Event/state handling
5. Cleanup and upgrade posture
6. Quick probes
7. Fast decision tree
8. Source checkpoints

The first five are confirmations of how the app is set up. The probes then test init/auth, join/start and media controls, the decision tree maps symptoms to likely causes, and the source checkpoints list the official and raw docs. She can hand the list to the team as it stands.